# Code review: the opening of a Python MCP chatbot client

This review covers the top of `client.py` for a Model Context Protocol (MCP) chatbot modeled on the Python version of "Build an MCP client" (docs version 2026-07-28). The imports are omitted.

```python
load_dotenv()

ANTHROPIC_MODEL = "claude-haiku-5-5"
MAX_TOKENS = 10000
MAX_TOOL_TURNS = 10
SUPPORTED_IMAGE_TYPES = {"image/jpeg", "image/png"}

class MCPClient:
    def __init__(self):
        self.client: Client | None = None
        self.exit_stack = AsyncExitStack()
        self._anthropic = Anthropic(api_key="pasted-key-here")
        self.tools: list[dict] = []
```

**Key handling.** The key is pasted into the file, although `ANTHROPIC_API_KEY` must be kept secure. Take the key from the Claude Console, put it in `.env` as `ANTHROPIC_API_KEY=your-api-key-goes-here`, run `echo ".env" >> .gitignore`, and let `load_dotenv()` from `python-dotenv` load it.

**Anthropic client.** The tutorial's class starts with `_anthropic` set to `None` and builds the client the first time it is needed:

```python
@property
def anthropic(self) -> Anthropic:
    if self._anthropic is None:
        self._anthropic = Anthropic(api_key=os.getenv("ANTHROPIC_API_KEY"))
    return self._anthropic
```

**Missing state.** The connection, the `AsyncExitStack`, and the `tools` list are present, but `self.messages: list[dict] = []` is absent. That list holds the conversation, which is what lets Claude answer follow-up questions.

**Image types.** The set is incomplete. The Anthropic Messages API accepts four image types: `image/jpeg`, `image/png`, `image/gif`, and `image/webp`. Add the last two.

**Limits.** The model name, `MAX_TOKENS = 10000`, and `MAX_TOOL_TURNS = 10` all match the tutorial. A comment on `MAX_TOKENS` is worth adding: `claude-haiku-5-5` thinks adaptively unless it is told otherwise, and `max_tokens` limits the thinking and the reply together, so anyone lowering the number still has to leave room for both.